**Code review: a platform capability table for Claude Managed Agents**

A pull request adds this Python module, which a deployment script reads to decide which built-in tools a Claude Managed Agents agent can count on. The built-in tools are known together as the agent toolset.

```python
ALL_TOOLS = ["bash", "read", "write", "edit", "glob", "grep", "web_fetch", "web_search"]

PLATFORMS = {
    "Claude API": {"status": "stable", "tools": ALL_TOOLS},
    "Claude Platform on AWS": {"status": "beta", "tools": ALL_TOOLS},
    "Amazon Bedrock": {"status": "beta", "tools": ALL_TOOLS},
}
```

**Comment 1: the first status is wrong.** The agent toolset is in beta on every model, so no row can say "stable". The Claude API and Claude Platform on AWS have the same entry: the toolset comes through the Managed Agents API, its status is beta, and it covers all models.

**Comment 2: the Bedrock row lists two tools too many.** Amazon Bedrock also offers the toolset in beta for all models, but `web_fetch` and `web_search` are not available there. Claude Platform on AWS and Amazon Bedrock are separate rows with separate rules, and only Bedrock has this exception.

**Comment 3: the beta header is missing.** The toolset requires the beta header `managed-agents-2026-04-01`. Please record the value next to the table.

The revised module:

```python
BETA_HEADER = "managed-agents-2026-04-01"
ALL_TOOLS = ["bash", "read", "write", "edit", "glob", "grep", "web_fetch", "web_search"]
WEB_TOOLS = {"web_fetch", "web_search"}

PLATFORMS = {
    "Claude API": {"status": "beta", "tools": ALL_TOOLS},
    "Claude Platform on AWS": {"status": "beta", "tools": ALL_TOOLS},
    "Amazon Bedrock": {
        "status": "beta",
        "tools": [t for t in ALL_TOOLS if t not in WEB_TOOLS],
    },
}
```

With these changes, the Bedrock row resolves to six tools, and the other two rows keep all eight.